GitHub Discussions for the `modelcontextprotocol/ext-apps` repository, at https://github.com/modelcontextprotocol/ext-apps/discussions, hosts broader conversations about the direction of MCP Apps, the Model Context Protocol (MCP) extension for interactive UI applications. It serves a different purpose from the repository's issue tracker. A specific problem or a particular improvement idea is opened as an issue, while talk about where the extension as a whole should go takes place in Discussions.